After an acquisition, an in-house M&A lawyer finds that one acquired company is registered in a place his tracker has no rules for. He wants to gather the right details before sitting down to add it. When a jurisdiction is missing from its reference table, the entity-compliance skill in Anthropic's claude-for-legal corporate-legal plugin has Claude say so and capture the requirements, so that they can be tracked going forward. Claude asks four questions about that entity in that jurisdiction:

1. What type of filing is required: annual report, franchise tax, confirmation statement, annual return, or something else?
2. When is it due: a fixed date like May 1, an anniversary month, or other?
3. What is the typical fee? An approximate figure is fine, and so is "unknown".
4. Who is the registered agent or local filing agent there?

His answers are stored in the tracker's `custom_jurisdictions` block.